`disableAutoUpdates` and `autoUpdaterEnforcementHours` are the Claude Desktop MDM keys that controlled updates in the baseline managed configuration listed under v1.3036.0 (2026-04-16). `disableAutoUpdates` is a boolean that blocks auto-updates. `autoUpdaterEnforcementHours` is an integer that sets the auto-update enforcement window. As MDM (mobile device management) key names, both are used for plist or registry deployment.